**Grey grant checkboxes in the Claude Enterprise role editor**

Sometimes the checkboxes for grants (programs issued by Anthropic to the organization) appear grey while someone edits a custom role in Claude Enterprise. Hovering over a box displays this message: "Only organization owners can change which grants this role has." The cause is a permission limit, because assigning grants is restricted to two roles. The way forward is to ask an Owner or Primary Owner of the organization to make the change.